**The `name` field in a pinned MCP tool entry**

`name`, inside an item of an `mcp_toolset`'s pinned `tools` array, is the tool's name just as the Model Context Protocol (MCP) server lists it, with no server name attached. It sits beside `description` and `input_schema`. Pinning is a beta part of the Messages API's MCP connector, enabled by `mcp-client-2026-09-15` or `mcp-client-2026-11-21`.

```json
{
  "name": "echo",
  "description": "Returns the text it receives.",
  "input_schema": {
    "type": "object",
    "properties": { "text": { "type": "string" } },
    "required": ["text"]
  }
}
```